Aaron Dignan, Rocket Money's VP of Product & AI, described the company's view of how people will use AI agents in Anthropic's case study on Rowan, Rocket Money's Claude-based financial agent. "Our hypothesis is that people will eventually hire a handful of specialized agents for the major roles in their life, not one agent for everything," he said. Dignan presented the idea as a hypothesis about the future.